`include_inherited=True`, passed to `client.organization.workspaces.rate_limits.list()` in the Anthropic Python SDK, widens a workspace listing from its overrides to every rate limit that applies to it. Over HTTP the equivalent is `include_inherited=true` on `/v1/organizations/workspaces/{workspace_id}/rate_limits`, part of Claude's Rate Limits API and reached with Admin API credentials. Iterating the result fetches further pages automatically.

```python
import anthropic

client = anthropic.Anthropic()

rate_limits = client.organization.workspaces.rate_limits.list(
    "wrkspc_01JwQvzr7rXLA5AGx3HKfFUJ",
    include_inherited=True,
)

for entry in rate_limits:
    for limit in entry.limits:
        print(entry.group.type, limit.type, limit.value)
```